Getting the power of tool use in a Claude application with much less development overhead comes down to who creates and maintains the tool implementations. If specialized servers carry that code, a developer gains sophisticated integrations, such as one with GitHub, without building and maintaining all of it personally. That reassignment of the work is the central point and key benefit of the Model Context Protocol (MCP) and its MCP Servers.